A sweep cell can fail on Opus 4.7, or carry the wrong label on an older model, when reasoning settings pass through LiteLLM's generic `reasoning_effort` kwarg. The cause is that the kwarg translates to `thinking.type.enabled`, a legacy form that Opus 4.7 does not accept. Sending Anthropic's native parameters avoids the problem. These parameters have changed from release to release, so a fresh look at the extended-thinking and effort documentation usually pays off before any harness is patched. Both points come from `references/sweep.md` in the eval-audit-and-sweep Claude Code skill.